Claude Opus 5.6 can show more caution in agentic tasks than a developer needs. An agentic task is one where the model works through several steps on a user's behalf. Two examples illustrate the pattern. The model might pause because a step has a minor side effect. It might also read a warning from another agent as if it were a binding rule, and leave the requested work unfinished.